A freelance agency builds a tool that upgrades clients' websites. For each job it points an agent at the client's GitHub repository, which many outside contractors have committed to over the years. The agent can run shell commands and fetch web pages.

Before mounting such a repository in Claude Managed Agents, the developer should check its `.claude/skills/` directory. A repository mounted with the `github_repository` resource in a cloud sandbox has that root directory scanned at session start, and the skills in it become agent instructions with no review step. Session tools like `bash`, which executes shell commands, and `web_fetch`, which fetches content from a URL, give any injected instructions real capability.

Two practices follow. Mount only repositories you trust, and audit `.claude/skills/` before mounting one that has external contributors.